A research technician needs starting cutoffs for removing poor-quality cells and rarely seen genes before a dataset goes into a model. The scvi-tools skill in Anthropic's Bio-Research plugin has a data preparation reference whose basic filtering step gives standard quality control (QC) values for scanpy, imported as `sc`.

Cells are filtered with a minimum of 200 genes and a maximum of 5000 genes. Cells are kept only if `pct_counts_mt`, the percentage of counts from mitochondrial genes, is below 20. Genes are kept if they appear in at least 3 cells. The `pct_counts_mt` column comes from `sc.pp.calculate_qc_metrics`, run once mitochondrial genes have been flagged in `adata.var['mt']`.

```python
sc.pp.filter_cells(adata, min_genes=200)
sc.pp.filter_cells(adata, max_genes=5000)

sc.pp.calculate_qc_metrics(adata, qc_vars=['mt'], inplace=True)
adata = adata[adata.obs['pct_counts_mt'] < 20].copy()

sc.pp.filter_genes(adata, min_cells=3)
```